If a user sends a message to an idle session while its end-of-session script is still saving work, no other runner can pick the session up until the script is done. This holds in Claude Code self-hosted environments (Team and Enterprise, public beta) on runners at v2.1.236 or later, for sessions idle after a turn, for those left with only background tasks once the turn ended, and for startup timeouts. The order is fixed: stop the child, run the `post-session` hook to completion, then release.